# Practice problems: who qualifies for Enterprise Frontier Safeguards?

These problems concern platforms that serve Claude to end customers on Claude Platform and offer Enterprise Frontier Safeguards (EFS). To *mark* a customer is to flag their user profile as eligible.

**Problem 1.** A sales page promises EFS to every customer who signs up. Is that accurate?

*Answer:* No. Some customers can't get EFS through the platform. Eligibility is established at onboarding, under rules that also say how to serve customers without EFS.

**Problem 2.** Anthropic approved a platform's criteria in writing. A customer with a direct agreement meets them. Must the platform look at Anthropic's eligibility list?

*Answer:* No. It records the criteria, the date and the result, then marks the customer.

**Problem 3.** Another customer of that platform fails the criteria. What comes next?

*Answer:* The platform records that result and also checks the eligibility list. The written criteria come first and the list second.

**Problem 4.** While an administrator marks a user profile, the Claude Console shows a link to the Verification Portal (https://portal.anthropic.com). Should the marked customer receive it?

*Answer:* The link isn't needed. Anthropic accepts the platform's mark in place of its own verification, and on Claude Platform no EFS verification link is created or sent for a marked customer.

**Problem 5.** Anthropic told a different platform that its customers apply directly. An engineer there asks for the eligibility list. What should they hear?

*Answer:* That platform receives no list and marks nobody. Each of its customers must hold their own bucket and key, and each reviews their own Safety Cases.